**Where the label on an MCP tool call comes from**

When tools from an MCP (Model Context Protocol) server show up in Claude's output in Claude Code, they carry a label, and commands like `claude mcp remove` refer to the server by that same word. You picked it yourself at registration. Had the documentation server been registered as `docs` instead of `claude-code-docs`, it would work the same way under the shorter label:

```bash
claude mcp add --transport http docs https://code.claude.com/docs/mcp
claude mcp remove docs
```

That label is the name argument of `claude mcp add`.